While onboarding a new hire, a team lead shares her screen and notices that their chat panels for Claude in VS Code don't match. The new hire installed the Claude Code extension this week, and his panel has a different layout from hers, so her directions about where to click confuse him.

As of v2.1.339, first-time installs of the Claude Code extension in desktop VS Code get a particular default design for the chat panel, which is what the new hire sees. Anyone whose panel looks different from that design can get it by turning on the **New Look** setting. The team lead turns on **New Look** so that her chat panel uses the same design as his first-time install.